To put a readable name on a `chan_` project ID from Claude Platform's Usage and Cost Analytics API (beta header `analytics-usage-cost-2026-08-24`), choose the call by the prefix. Some of these IDs might stay unnamed: projects that are private, deleted, or nameless return a `project_name` of `null`, which appears as `None` in Python, `nil` in Ruby, `Optional.empty()` in Java and `""` in Go. For this prefix, skip Get Chat Project Usage and send the lookup to Get Project Usage.